Percent of total tokens is the preferred unit for findings in a Claude Code usage report, used wherever a figure allows it. The denominator is `overall.input_tokens.total + overall.output_tokens`, both taken from the analyzer's JSON output. Claude writes between three and five findings, each on a single line. Anthropic's session-report skill directs these findings into the part of its template marked `<!-- AGENT: anomalies -->`.